**Stopping or replacing a shared join link in Claude**

An admin of a Claude Team or Enterprise organization may want to halt joining by link altogether, or only to retire the current link. Halting it kills every existing link at once and blocks link joins until the feature is turned back on; that action is disabling the invite link. Retiring it swaps in a fresh link and voids the old one right away; that action is regenerating. Anyone whose link was voided either way needs a new one from their admin.